When your gateway team tells you that the organization's LLM gateway (its proxy in front of the model provider) leads to Claude Platform on AWS, Claude Code needs a provider-specific setup instead of `ANTHROPIC_BASE_URL`. Skip this setup if the team didn't name that provider. It consists of four variables: a base URL, a workspace ID, a skip-auth flag that stops Claude Code from signing requests with cloud credentials, and the provider switch `CLAUDE_CODE_USE_ANTHROPIC_AWS`. PowerShell sets them as follows, with example URL and ID values:

```powershell
$env:ANTHROPIC_AWS_BASE_URL = "https://llm-gateway.example.com/anthropic-aws"
$env:ANTHROPIC_AWS_WORKSPACE_ID = "wrkspc_01ABCDEFGHIJKLMN"
$env:CLAUDE_CODE_SKIP_ANTHROPIC_AWS_AUTH = "1"
$env:CLAUDE_CODE_USE_ANTHROPIC_AWS = "1"
```